`BetaManagedAgentsWebSearchToolConfigParams` is the Java SDK config class for the `web_search` tool in Claude Managed Agents (beta). The `web_fetch` tool has a class of its own, `BetaManagedAgentsWebFetchToolConfigParams`. Both builders accept `.enabled(...)`, and each built config joins the agent toolset through its own `.addConfig(...)` call.

```java
var toolset = BetaManagedAgentsAgentToolset20260401Params.builder()
    .addConfig(BetaManagedAgentsWebFetchToolConfigParams.builder().enabled(false).build())
    .addConfig(BetaManagedAgentsWebSearchToolConfigParams.builder().enabled(false).build())
    .build();
```

Pass `true` only where the job as described needs the web. General-purpose or open-ended jobs keep `false`.